Python 3.11 is the minimum interpreter for the reference custom tool loop, the async pattern that answers custom tool calls in Claude Managed Agents and survives reconnects and restarts. The loop also depends on the `anthropic` package at version 2.19.0 or later. Both conditions apply together, so an environment has to meet each one before running the loop.